`GetFile`, `GetBatchInference` and `GetSkill` are IAM actions on Claude Platform on AWS that reach past metadata to the content itself. `GetFile` authorizes `GET /v1/files/{id}/content`, `GetBatchInference` authorizes `GET /v1/messages/batches/{id}/results`, and `GetSkill` authorizes `GET /v1/skills/{id}/versions/{version}/content`. Because all three start with `Get`, a principal with read-only access is able to retrieve file bytes and batch results in addition to listing files and batches.